**Does the Claude Compliance API log simply opening a chat, or only creating, editing and deleting one?**

Views are logged too. When a user views a Claude.ai chat conversation, the activity feed at `GET /v1/compliance/activities` records a `claude_chat_viewed` activity. Its `claude_chat_id` is the conversation that was viewed, such as "claude_chat_01Ab...". The optional, nullable `claude_project_id` gives the project the chat belongs to, if it belongs to one, such as "claude_proj_01Ab...". The `actor` field describes who viewed it. A user who was denied access to a chat produces a different activity, `claude_chat_access_failed`. To fetch only views, use the `activity_types[]` filter, which cannot be combined with `exclude_activity_types[]`:

```
GET /v1/compliance/activities?activity_types[]=claude_chat_viewed
```